**Writing `unattendedLimitMinutes` on a Linux SSH host**

`unattendedLimitMinutes` sets how long Claude Desktop's remote server and its Claude Code engines run on a Linux SSH host with no connection. It requires Claude Desktop 6.6395.0 or later on each connecting device. For 60 minutes, run these commands as root:

```bash
install -d -m 0755 -o root -g root /etc/claude-desktop-ssh &&
rm -f /etc/claude-desktop-ssh/settings.json.new &&
printf '%s\n' '{"unattendedLimitMinutes": 60}' > /etc/claude-desktop-ssh/settings.json.new &&
chown root:root /etc/claude-desktop-ssh/settings.json.new &&
chmod 0644 /etc/claude-desktop-ssh/settings.json.new &&
mv -fT /etc/claude-desktop-ssh/settings.json.new /etc/claude-desktop-ssh/settings.json
```

If you adapt them, keep the `rm -f` line and the `-T` option. If another account owns `/etc/claude-desktop-ssh` or has been able to write to it, replace the whole folder instead of running these commands. Tell users first, because remote servers already past the limit stop within two minutes and running turns are lost.